**Q: CI job using Claude Code dies whenever the org sign-in ends. Options?**

A: There are two for a scheduled or CI job that uses a sign-in to an organization managed from the Enterprise Admin Console.

The first is to renew the sign-in. Run this in the job's account about every three weeks:

```
claude auth login
```

The second is to drop the sign-in. Run this in that account:

```
claude auth logout
```

Then run the job without the sign-in, with a provider and managed settings on the job's computer.

If you keep the sign-in and Claude Code signs your developers in with in-app Google, Workforce Identity, or Entra ID sign-in, the job's account also needs that in-app sign-in, which you make with `/login` in Claude Code.